**Q: We store conversations in a database and rebuild `messages` from it on each turn. With the MCP connector beta, what do we have to persist from assistant replies?**

Persist the whole assistant message. With the `mcp-client-2026-09-15` beta on the Claude API, a reply may open with `mcp_tool_listing` blocks, one per MCP server whose tool list the API fetched. If you replay that message exactly as it came, listing blocks included, later requests reuse the list instead of querying the server again. A storage layer that saves only text would lose them.

Your request builder has a matching duty: each request that carries an `mcp_tool_listing` block must send the `mcp-client-2026-09-15` header, so a conversation reloaded from storage needs the header too. The beta is available on the Claude API and on Claude Models on Google Cloud (Anthropic managed).